Three Opus models, three Sonnet models and one Haiku model are all that one platform lists for keeping recent turns verbatim after a summary: Claude Opus 4.8, 5 and 5.5; Claude Sonnet 5, 5.5 and 5.6; and Claude Haiku 5.5. A project built on Claude Opus 5.6, Opus 4.7, Opus 4.6, Sonnet 4.6, or any Fable or Mythos model will not find it there. This seven-model set, the smallest for keep-tail compaction (beta), belongs to Microsoft Foundry (hosted on Azure).